An engineering manager caps each developer's budget at the team's proxy, yet one developer kept working past the cap. The proxy had answered `429`, and the Claude apps gateway had moved on to the next destination in its `upstreams` list.

From v2.1.267 on the gateway server, a per-user limit can hold. When an upstream with `forward_user_identity: true` in `gateway.yaml` answers `429` to a request that carried the developer's email, the gateway returns that response as-is instead of failing over. The proxy's other responses follow the ordinary failover rules.

She has two more things to check besides that setting. Before v2.1.267, every `429` failed over. Also, if the developer's identity provider token has no email, requests go without the email headers, so a `429` counts as upstream capacity and fails over. When the email is in another claim, `oidc.email_claim` points the gateway to it.